**Waiting ten minutes and resending changes nothing**

An engineer sees a 400 about a thinking block on Claude Fable 5.2, assumes a passing fault, waits, and submits the identical request. It fails again, since the cause sits in the body: the history ahead of that thinking block was edited after the block was produced. Counting the conversation's tokens while investigating may fail too, because `count_tokens` can return that very 400. No number of repeats clears this Claude API error, which is recognizable by the sentence "The block is bound to a different conversation."